Nadia, a contractor wiring up CI for a retailer, needs each finished answer sent from distant test runners back to her test job, labelled with the ID her script already holds.

For Claude Code self-hosted environments (public beta, Team and Enterprise plans), the remote-runner variant of the capture Stop hook does this. She sets `E2E_REPLY_URL` on the runner to an endpoint her test driver controls.

```sh
#!/bin/sh
[ -n "${E2E_REPLY_URL:-}" ] || exit 0
sid=$(printf '%s' "${CLAUDE_CODE_REMOTE_SESSION_ID:-}" | sed 's/^cse_/session_/')
[ -n "$sid" ] || exit 0
jq -r '.last_assistant_message // empty' | \
  curl -fsS -X POST --data-binary @- "$E2E_REPLY_URL/$sid" >/dev/null 2>&1
exit 0
```

The `sed` step converts the `cse_` prefix to `session_`, matching the ID the dispatch CLI prints. The hook is a no-op when the URL or session ID is empty, and it always exits 0. It belongs on test runners only, installed before the runner starts.